On Monday, Tomás reopens Friday's task on a sales deck and finds that Claude saves slides without asking but wants approval again to upload a product photo. Both behaviors are expected in Claude Desktop on third-party (3P), where **Allow for this task** stops repeat prompts for one kind of change to designs and decks.

In 20.10192.0 or later, the choice for creating and saving stays with the task after the app restarts, and after the same user signs out and in again. It ends when the task is deleted or when another person writes in the task. Where the sign-in doesn't name the user, as with an API key, signing out ends it too.

The choice for uploads ends at the latest when the app quits, so Tomás has to make it again. Before 20.10192.0, every choice ends that way.